**Q: Quick check before I write this module: the Anthropic provider's model list has five effort levels, with an `xhigh` as well as a `max`, correct?**

Correct. The `anthropic_models` data source of the Anthropic Terraform provider (`anthropics/anthropic`) reports effort (`reasoning_effort`) support and available levels under `items.capabilities.effort`. That object has five nested effort-level attributes: `low`, `medium`, `high`, `xhigh` and `max`. The `xhigh` and `max` levels are separate attributes, each with its own entry.

Next to those five sits a Boolean, `items.capabilities.effort.supported`, which says whether the model supports the effort capability. All six attributes are read-only, so your configuration reads them from the returned `items` and does not set them.